**All enabled members arrive together**

One tool search hit on a computer use or browser use toolset brings every enabled member tool into Claude's context at the same time. The Claude API treats such a toolset as a single unit for deferral and expansion, which rules out mixed values: enabled members must all resolve to the same setting. The setting is still written member by member, in the entry's `configs` object, and an entry-level value gets the request rejected. These rules govern `defer_loading` on `computer_toolset_20260801` and `browser_toolset_20260801`. Tool search requires Claude 4.5 or a later model.